An artifact is something that a user edits inside Claude and exports once it is finished. In the Claude app, a request for a deck or document may produce an artifact instead of a file when the request names no file format. For example, asking only for "a presentation on our survey results" leaves the format open, so Claude may build the deck as an artifact. The user then makes changes in Claude and exports the result at the end.